Resending a refused request within two seconds was the practice behind Anthropic's reported cost for keeping a 5-minute prompt cache warm through 45-minute pauses on Claude Fable 5.1. Earlier sessions made only one attempt per refresh, and rate limits turned some of those attempts away, so their results were left out of the average. The calls in question are keep-alive requests, which send the unchanged prefix with `max_tokens: 0`.